**Briefing: how `/policy-redraft` relates to neighboring skills**

This briefing covers the `/policy-redraft` skill in the regulatory-legal plugin of Anthropic's claude-for-legal GitHub repository. The skill writes a Policy Redraft Memo proposing marked-up changes that close a gap between a policy and a rule.

**What comes in.** Two skills feed it. `policy-diff` supplies a per-requirement gap analysis, and `gap-surfacer` supplies the gap tracker. Their output carries source tags, which record where a piece of information came from, and `[verify]` flags, which mark unverified items. Claude is instructed to carry both through into the redraft.

**What happens to severity.** The skill applies a severity floor. When the upstream gap is rated 🔴 or 🟠, the memo's Bottom line carries that same severity. The stated reason is that "Silent demotion is a contradiction a reviewing lawyer cannot see." For the rule itself, the skill points to the `## Cross-skill severity floor` heading in the plugin's CLAUDE.md.

**What goes back to the tracker.** Nothing does. The skill does not mark the gap closed, does not mark it in-progress and does not touch the `notified` field. A team that wants a paper trail showing that a redraft exists has a manual route: once the redraft is applied and approved, the policy owner or the user can update the gap entry with a resolution note, using this command:

```
/regulatory-legal:gaps --close
```

**How much one run covers.** The working principle is "One gap, one policy, one memo." Multi-policy redrafts are outside the skill's scope, as is the "apply" workflow. The skill's file describes a `:package` command for multi-policy fan-out and an `:apply` command with an approval gate as future skills.